A model entry in a self-hosted Claude Managed Agents server's settings lets the server use a model without reading the provider's model list. It applies when `inference.provider` is `anthropic` or `bedrock`, the model is newer than the server's release, and the list is unreadable, so that saving an agent fails with `model is not supported`. Set `effort_default` in the entry and restart your servers.